`anthropic-workspace-id` is the request header that names the workspace in a curl call to the beta Managed Agents Update Session operation on Claude Platform on AWS:

```bash
-H "anthropic-workspace-id: $ANTHROPIC_AWS_WORKSPACE_ID"
```

The value comes from the shell variable `ANTHROPIC_AWS_WORKSPACE_ID`. The AWS URL, `https://aws-external-anthropic.$AWS_REGION.api.aws/v1/sessions/$SESSION_ID`, holds only the region and the session ID, so this header is where the call states its workspace.